Halfway through an hours-long attack on a graph colouring problem, a doctoral student's laptop runs out of battery. She wants to continue without losing the afternoon's work.

With `/math-proof:siege`, the multi-agent skill of the math-proof plugin for Claude Code, she gives her original command line again in the same directory. The skill treats an existing `state.md` in the run directory DIR as a resume. It first checks that `DIR/problem.md` holds the same problem as the one given, comparing text while ignoring differences in whitespace and line endings, or using `cmp` for a file. If the problem matches and the run is unfinished, Claude reads `problem.md` in full, reads `state.md`, and continues from the phase recorded there instead of starting over. It never redoes a step whose output files exist and never rewrites `DIR/problem.md`.